**Q: One of our analysts has a Chat seat on our dual-seat Claude Enterprise plan. If I grant Claude Code in her custom role, that unlocks it for her, right?**

No. On a dual-seat Enterprise plan, the kind with Chat seats and Chat + Claude Code seats, a custom role can't lift a restriction that comes from the seat. Someone on a Chat-only seat stays locked out of Claude Code even when their custom role grants it. The limit also runs the other way: a member whose custom role leaves out the chat capability has no chat access, whichever seat type they hold. For your analyst, the role grant alone isn't enough while she remains on the Chat-only seat, so plan your roles and seat assignments together.